After testing a prompt for Claude, you want to see exactly what the model wrote for each test case, understand why some outputs earned poor scores, and learn what was absent or wrong. Claude Academy's course Claude with Google Cloud's Vertex AI labels these three views individual test case results, scoring breakdown and reasoning. They are the typical contents of the prompt evaluation report that most evaluation frameworks produce.